**Setup that lives in the repo and runs locally and in the cloud**

*Q: I'd love to commit our dependency install step once and have Claude Code run it on my laptop and in cloud sessions too. Is there a way, and does it always fire?*

Use a SessionStart hook. It is setup committed to the repository, defined in `.claude/settings.json`, and it runs in local and cloud sessions each time one starts or resumes.

It doesn't fire everywhere. An Anthropic-hosted session with several repositories loads no hooks from any repository's `.claude/settings.json`, so use a setup script there. A project's cloud threads skip those hooks too: use a setup script when Anthropic-hosted, or a hook in the runner host's settings when self-hosted. Install hooks also fail under **None** network access, because they can't reach package registries.